**Q: A teammate told me that if I add a big new method to a generated file in anthropic-sdk-rust, it won't be wiped out the next time the code is regenerated. Is that so?**

Your teammate is right. In the Anthropic SDK for Rust repository, new generator output is merged with hand edits, so an edit to a generated file survives regeneration, though it can conflict with it. Adding a new file, a new method or a block in a method body is usually fine, even a large one.

Changing lines that the generator writes, such as a method's parameters or how it builds the request, is likely to conflict the next time the OpenAPI spec changes. When resolving a conflict with a codegen push, don't bring back code the generator removed.